**Beta header added late: results from October 21, 2026**

A beta header that first appears partway through a conversation did not disturb the prompt cache in Anthropic's Messages API test of October 21, 2026. A first per-message effort change may send one. In all 54 trials, the request read everything that the previous request had cached. Trials used 5,000-token conversations on Claude Fable 5.1, Claude Opus 5.5, Claude Sonnet 5.5, and Claude Haiku 5.5, plus 100,000-token conversations on all but Claude Fable 5.1, with one-word replies. A system message sent without any beta header also read everything, in all 15 trials.